**Streaming Resumable Messages requests**

Streaming is the way to send Resumable Messages requests, the same as for other long requests to the Claude API. Resumable Messages is the beta that lets a paused turn continue in a later request. A client working with raw stream events builds each response from them and applies one filter: a block that closes with `incomplete: true` is left out of `content`, which is meant to hold complete blocks only.